A freshly opened Claude Managed Agents event stream replays nothing, because it carries only events that occur from the moment it opens. A PHP worker that restarts in the middle of a session therefore needs a second input, the listed history, to learn what happened earlier. It calls `$client->beta->sessions->events->streamStream()` first so that live events buffer, walks `$client->beta->sessions->events->list($session->id)->pagingEachItem()` second, and reads the live stream last, skipping any event the history already contained. Reading the live stream onward in this way is called tailing, and the whole sequence is the reconnect pattern.